From a cold install to a fixed bug is the first stretch of a one-hour Anthropic session on Claude Code, the agentic coding tool. The same hour also takes in teaching Claude a codebase's rules and showing how a team grows from one agent to a fleet of them. The session is the webinar "Claude Code: Foundations".